# Design Note: Request Inputs for a List Compliance Roles Wrapper

**Goal.** We want one small function that fetches an organization's roles from the Claude Compliance API. The matching endpoint is List Compliance Roles, `GET /v1/compliance/organizations/{org_uuid}/roles`, which returns the list of roles for the organization named in the path. This note records how the wrapper treats each input.

**Organization.** The wrapper takes the organization's UUID as a required string argument and places it in the `org_uuid` position of the URL.

**Headers.** The endpoint defines two. The `anthropic-version` header is a string, and because it carries no optional marking, the wrapper sends it on every call. The `x-api-key` header is an optional string, so the wrapper does not demand a value for it.

**Result count.** The `limit` query parameter caps how many results one response contains, and it is optional. Callers have three sensible choices:

| Caller's situation | What to send |
|---|---|
| No preference | Omit `limit` and accept the default of 500 |
| Wants the most roles per request | `limit=1000`, the maximum |
| Wants to inspect the shape of one role | `limit=1`, the minimum |

The wrapper checks that a supplied `limit` falls within 1 to 1000 before it builds the request. It leaves the parameter off the URL when the caller gives none, which lets the API's own default apply.